The gotchas file of the review-reputation skill in Anthropic's Small Business plugin is a list of mistakes for Claude to avoid, and one entry is titled "Gmail keyword list too narrow." It warns that customers don't use standard complaint keywords. According to the file, a 1-star experience often surfaces as "took forever" or "never again," not as "disappointed," so a keyword list used to search Gmail can be too narrow to catch it.